Generic answers are what an AI tends to produce when it knows nothing about a scientist's work. The remedy is to supply the right context and keep it available from one session to the next, so the AI starts out knowing the research, the methods and the goals. Claude Academy's beta course AI Fluency for Scientists teaches this, and provides five experiments to try, under the title "Give AI the context and goals it needs."